**Pinning versions and wrapping helpers in Zoom React Native apps**

Two practices are advised for apps that use the Zoom Video SDK on React Native: pin versions, and maintain adapter boundaries at the app level around helper and event APIs. They respond to the size and changeability of the React Native reference, whose many helpers, enums and types evolve from release to release. The partner-built Zoom plugin for Claude, in anthropics/knowledge-work-plugins, names this risk API surface drift on its "Deprecated and Contradictions" page.